`workspace_geo` is the argument in the `data_residency` block of `anthropic_beta_workspace` that names the geographic region for workspace data storage. In the Anthropic Terraform provider its only available value is "us", which is also the default when it is omitted. It can be set only when the resource is created and is immutable after that, so a plan that changes it fails.

```terraform
data_residency = {
  workspace_geo = "us"
}
```